Before letting an agent buy and manage web addresses for his startup, Oren wants a dress rehearsal. He would like to watch the whole sequence run from start to finish, but he refuses to pay for throwaway names or leave test purchases in a live system.

The Porkbun MCP server provides a way. It is Porkbun's official plugin in the Claude marketplace and exposes the Porkbun v3 API as tools for AI agents. Its users can mint a sandbox key, which is free and isolated. With that key they can rehearse the full domain lifecycle without spending money or touching a real registry.

Oren mints the sandbox key, gives it to his agent, and runs the workflow he has in mind. Since the sandbox is isolated, the rehearsal costs nothing and no real registry is involved.